**`messages` already begins with a compaction block and it's long again. Start a new conversation?**

*Week-long research agent on the Claude API. I assumed I'd used up my one shot.*

There's no need to start over. Compaction on demand (beta) can be repeated. A compaction block is the summary Claude writes on the server, which you place first in `messages` in place of the messages it summarizes. A conversation that already starts with such a block can be compacted again once it grows long again. As with any on-demand compaction, your application decides when, by sending a request with the `compact-2026-09-04` beta header and the top-level `compaction` parameter. This keeps the agent inside the context window and keeps its active context small.